Claude 3.7 drew this assessment from FutureHouse's Skarlinski in Anthropic's case study: "Claude 3.7 is an excellent model for orchestration." Skarlinski highlighted how it processed complex scientific literature while maintaining awareness of important metadata such as citation counts and journal quality. Compared to other approaches, Skarlinski said, this contextual reasoning "significantly improves our final outputs."